**Q: What needs settling up front before Claude starts a comps sheet with Anthropic's comps-analysis skill?**

A: Four questions come first under the comps-analysis skill in anthropics/financial-services, before any comparable company analysis is built:

1. "Do you have a preferred format or should I adapt the template style?"
2. "Who is the audience?" The skill's examples are an investment committee, a board presentation, a quick reference or a detailed memo.
3. "What's the key question?" This could be valuation, growth analysis, competitive positioning or efficiency.
4. "What's the context?" The options it names are M&A evaluation, investment decision, sector benchmarking and performance review.